**Keeping Claude Code from writing to sensitive files**

Writes to system directories such as /etc, to .env files or credentials, or through paths containing '..' traversal can be screened in Claude Code with a PreToolUse hook of type "prompt" that matches the Write and Edit tools ("Write|Edit"). The hook's prompt receives the target path through `$TOOL_INPUT.file_path` and requests an 'approve' or 'deny' verdict:

```
File path: $TOOL_INPUT.file_path. Verify: 1) Not in /etc or system directories 2) Not .env or credentials 3) Path doesn't contain '..' traversal. Return 'approve' or 'deny'.
```

Anthropic's plugin-dev plugin, in its "Common Hook Patterns" reference, names this the Security Validation pattern.